**Should "no output files" count as a failed run?**

*My job handler for Claude Managed Agents marks a task failed if the Files API listing is empty when `session.status_idle` fires. Too strict?*

On the first attempt, yes. Files that the agent wrote to `/mnt/session/outputs/` have to be indexed, and there is a short lag of about 1 to 3 seconds between the `session.status_idle` event and their appearance in `files.list`. A handler that lists immediately can therefore see an empty result for a run that did produce files.

Retry the listing once or twice before marking the task failed. This concerns cloud sandboxes: a self-hosted sandbox has no `/mnt/session/outputs/`, so waiting won't make its files appear.